**Empty fields in a trial record assembled from search results**

A field that no search result states stays `null` or `[]` when a trial record is put together from web search, which happens only in runs allowed to search but lacking a registry connector and web fetch. Stated values are copied without change. There is also an order of preference: registry page text, where a result displays it, ranks ahead of the sponsor's releases and publications. These are the instructions that Anthropic's Clinical Trial Forecast skill (anthropics/life-sciences repository) gives Claude.